An operations engineer inherited a Python link checker that keeps successes and failures in two lists on the object. Counts drift between runs, and he wants a repair that keeps both lists as they are.

Option 1 from Claude's web scraper review in the Claude Cookbook memory tool tutorial (May 22, 2025, run with Claude Sonnet 4.6 as `claude-sonnet-4-6`) fits that wish. It is the traditional thread-lock approach: create a lock in `__init__`, then wrap the appends to `self.results` and `self.failed_urls` in a `with self.lock:` block to protect the shared state.

```python
import threading

# in __init__
self.lock = threading.Lock()

# in scrape_urls, after result = future.result()
with self.lock:
    if "error" in result:
        self.failed_urls.append(result["url"])
    else:
        self.results.append(result)
```

The lock is one of three fixes in that review. Claude's recommended fix is a different one, Option 3, which gathers results in local lists in the main thread.